Ingrid runs platform engineering at an insurance company. Her team placed a launcher on its shared Linux development hosts, and the Claude Desktop on 3P configuration also names an AWS profile. A developer asks her which of the two leads when he opens a Code session over SSH.

The answer depends on the managed-configuration key `claudeCodeProcessWrapperEnabled`. Ordinarily, `inferenceBedrockProfile` ("AWS profile name") names the profile for inference credentials, and Code sessions over SSH to a Linux or macOS host sign in with that host's profile of the same name. With `claudeCodeProcessWrapperEnabled` on, the host's launcher leads over that profile.

Ingrid checks the deployed configuration and finds the key turned on. She tells the developer that the launcher leads on those hosts, so it is the first place to look when he investigates how an SSH session signed in.